**If there's a complaint or a security incident, can data from an Anthropic study be used to sort it out, and on what basis?**

It can in both situations. The Supplemental Anthropic Interviewer Privacy Policy lists investigating and resolving disputes as one purpose and investigating and resolving security issues as another. Each covers Study Participation Data, the responses, account data, and metadata collected from participants in Anthropic research studies, surveys, or interviews, and each rests on legal obligation and legitimate interests. For disputes, Anthropic's interest is in understanding and making reasonable efforts to resolve customer complaints, with a legal obligation in some cases. For security, its interest is in protecting user data and its systems from intrusion or compromise, alongside a legal obligation to provide adequate security safeguards.